**What exactly makes `continue_unthreaded` kick in on the Claude SDK thread helper? And does it go back to threads later?**

Two events trigger it:

- The API returns `thread_unsupported_request`.
- The helper has just replayed (re-sent the full conversation as a new thread), and the very next continue request gets `thread_not_found` again. That pattern means the API can't store this conversation.

In both cases the helper sends the current turn without `thread`, and all later turns too, so it doesn't switch back. You choose the setting when creating the helper for message threads (beta). In Python (`anthropic` 2.2.0 or later):

```python
thread = client.beta.messages.thread(
    model="claude-opus-5-6",
    max_tokens=16000,
    unsupported_request_behavior="continue_unthreaded",
)
```

TypeScript spells it `unsupportedRequestBehavior: "continue_unthreaded"`.